Halfway through each session, a home-renovation planning agent on the Claude API no longer needs its measuring tools. Its developer plans to save money by dropping those definitions and swapping in shorter standing instructions.

Both ideas are cost levers that edit `tools` and the `system` prompt, and that brings in one more required reading. Whenever a cost-optimization plan contains a lever that edits conversation history, `system`, or `tools`, Anthropic's Preserved thinking page has to be fetched. It governs which history edits are valid: on models that run the preserved-thinking check, a client-side edit of earlier turns invalidates later thinking. The client-side prune recipes in the cost guide and the cookbook do not account for this, so copying them is not enough.

The developer reads that page before keeping either lever in the plan and records it among the pages fetched, with the date.